A manually chosen token budget for Claude's reasoning is expressed in a Claude API request by setting the thinking type to `enabled` and supplying `budget_tokens`. In the Python SDK, a call to `claude-opus-4-6` might pair `max_tokens=16000` with this argument:

```python
thinking={"type": "enabled", "budget_tokens": 10000}
```

The name for this approach is extended thinking, and it is deprecated on the Claude 4.6 models. Anthropic's evaluations found that it is reliably outperformed by adaptive thinking, which leaves the amount of reasoning to the model.